The model ID of Claude Fable 5 takes a different form on each of the three AWS platforms:

```
claude-fable-5                    Claude Platform on AWS
anthropic.claude-fable-5          Amazon Bedrock
global.anthropic.claude-fable-5   Amazon Bedrock (bedrock-runtime)
```

Outside AWS there is no such variation. The Claude API, Microsoft Foundry, Claude Models on Google Cloud (Google managed) and Claude Models on Google Cloud (Anthropic managed) all identify the model as `claude-fable-5`.